**I'm a student starting in our immigration clinic next week and I've never done a client intake. What topics does the immigration template in Claude for Law School Clinics walk through?**

Seven topics appear in `immigration.md`, the immigration intake template for the plugin's `/client-intake` skill: status, entry, prior applications, country conditions, family, criminal history and timeline. Like the plugin's other templates, it gives the questions to ask in the order to ask them, with notes on sensitive handling. Criminal history is one such point, and the guidance for an immigration intake is to explain to the client why you are asking about it.